**VSDK_sendRawAudio**

VSDK_sendRawAudio is an official Zoom Video SDK sample for Windows that sends custom audio as a virtual microphone. It does so by implementing the `IZoomVideoSDKVirtualAudioMic` interface. According to the samples guide in the Zoom plugin for Claude, the application demonstrates PCM audio sending and sample rate matching, and it is the fifth and final step of the guide's recommended learning path.